**Q: Is there a signup form or download link for self-hosted Claude Managed Agents?**

The way in is your Anthropic account team: contact them and request access to self-hosted Claude Managed Agents. Before you do, it's worth checking whether your company has been through that already. When you belong to a Claude Console organization that has access, sign in to the Claude Console at https://platform.claude.com and switch to that organization. If none of your organizations has it yet, the request to the account team is the step to take.